**Decision guide: adapting a plugin or building an agent**

An investment firm that wants Claude to follow its own methods has two routes in Chapter 16 of Anthropic's guide "The AI investment firm." It can adapt an open-source plugin, or it can build an agent of its own.

**Does a published plugin cover the area?** Anthropic publishes open-source plugins for financial services, specifically equity research, financial analysis, private equity, and fund administration. It also publishes plugins for legal and finance teams and for code modernization. The guide describes each one as a starting point that the firm can adapt to its house methods.

**Do the firm's developers want to build the agent themselves?** The Claude Agent SDK (software development kit) is the tool for that. It takes the agent loop behind Claude Code and packages it as a library. The guide lists research, risk, reconciliation, and surveillance as areas where developers can build agents that work with the firm's data and follow its methods.

**Where will the agent run?** A firm that builds with the Claude Agent SDK has two choices:

- It can run the agents in its own environment.
- It can have Anthropic host them through Claude Managed Agents, which is in beta.

For example, a firm interested in equity research could begin by adapting the published plugin for that area. A firm that wants a reconciliation agent could have its developers build one with the SDK and then decide between its own environment and Anthropic's hosting.